**Troubleshooting RAG search results from `VectorIndex`**

These entries apply to the Python retrieval-augmented generation (RAG) example in the Claude Academy course "Claude with Google Cloud's Vertex AI". There, `store` is an instance of the course's custom vector database class `VectorIndex`, and `user_embedding` is the embedding (numerical vector) of the user's question. The search code is:

```python
results = store.search(user_embedding, 2)

for doc, distance in results:
    print(distance, "\n", doc["content"][0:200], "\n")
```

**The ranking seems backwards.** The printed number is a cosine distance, and smaller values indicate greater similarity. For the question "What did the software engineering dept do last year?", the Software Engineering section scored 0.71 and the Methodology section scored 0.72. Treating 0.72 as the better match misreads the score.

**Only two chunks come back.** This is the expected result of the call. The `2` passed to `store.search` requests the two most similar chunks.

**The printed text stops early.** The slice `[0:200]` limits the output to the first 200 characters of `doc["content"]`.

**A result cannot be read as a document.** Each item in `results` is a pair of a document and a distance, so the loop unpacks it as `doc, distance`.

**There is no text to show for a match.** Check that the original text was made retrievable when the embeddings were stored. Embeddings are arrays of numbers that tell a person nothing directly, and the real text is required both to see what the search found and to generate a response from it.

**The code is correct but the matches disappoint.** This implementation covers the core RAG workflow only. In real-world use the basic approach may not behave as expected in some scenarios and can need refinement.